**Q: Isn't "agentic code modernization" just a fancy name for having AI translate code from one programming language to another?**

Not according to Anthropic's Code Modernization Playbook. It says agentic code modernization "transcends simple language migration" and describes it as a fundamental transformation of how organizations build, maintain and evolve their software systems. Moving a codebase to a language such as Python or Java is one of the choices the playbook raises, but it also raises upgrading legacy systems and decomposing a monolith into microservices. In Anthropic's framing, the term covers a change in how software is built and kept up over time, which is broader than a conversion between languages.